**A session budget in place of the 500-reply stop**

A session budget is the spending control to attach to every unattended session on self-hosted Claude Managed Agents 0.20.0. It is needed because that release removed the stop at 500 model replies for turns that call sandbox or custom tools, so such a turn can run without a limit. The budget's amount is expressed in cents: "500" means $5, and "2000" means $20.